**We treat 429 and 529 responses as fatal in our extraction job. I saw some on structured output requests to Claude Sonnet 5.6. Is my schema invalid?**

Those status codes call for a retry. The Claude API can return 429 and 529 errors while it compiles a JSON output schema for Claude Sonnet 5.6, so change the job to send the request again instead of aborting. Schema keyword problems look different: most keywords that aren't part of JSON Schema produce a 400 error with structured outputs or strict tools on this model.

Check your dependency versions during the same change. Moving structured outputs or strict tool use to Claude Sonnet 5.6 calls for the latest version of your SDK.